**Keyword search in MongoDB for a managed agent's tool**

When a tool on Claude Managed Agents has to match words in text fields, MongoDB's `$search` stage handles it. The stage takes an index name and a `text` operator holding the query string and the field paths, and a separate `$limit` stage caps the results. In Python, with `LEXICAL_PATHS` as the configured fields to search:

```python
[
    {"$search": {"index": search_index, "text": {"query": query, "path": LEXICAL_PATHS}}},
    {"$limit": limit},
]
```

Append a `$project` stage and you have the pipeline returned by `build_lexical_pipeline`, the full-text builder in the Claude Cookbook's MongoDB Atlas fraud-review recipe.